**Drafting our runbook. Should `user_profile_not_billable` and `user_profile_billing_not_authorized` get one page or two?**

Treat them together. Both are 403 codes from Claude Platform OAuth linked billing (beta), and they overlap: a request that matches causes of both can receive either code. Picture a call sent with the wrong credential for a customer who also hasn't linked. Either code is a valid response to it, so the one you receive doesn't rule out the other's causes.

Have the runbook start with the causes for the code that came back. If those don't explain the refusal, the next step is to go through the other code's causes.